# How to dictate a prompt in Claude for M365

Claude for M365 is the add-in that brings Claude into Excel, PowerPoint, Word, and Outlook. Its dictation feature lets you say a prompt aloud in place of typing it. Two conditions must both hold before you begin: you are working in the desktop version of the application, and your organization uses direct Claude authentication, meaning the add-in does not connect through a third-party platform.

## Steps

1. **Choose a microphone if you need a different one.** Hover over the microphone icon in the chat input. An arrow appears, and clicking it lets you select another microphone.
2. **Turn on listening.** Click the microphone icon itself, which sits on the right side of the chat input.
3. **Say your prompt.** The composer, the area that holds your prompt text, fills with your words in real time while you are still talking.
4. **Finish in one of two ways.** A second click on the microphone icon stops listening. Pressing Enter stops listening and sends the prompt in a single step.

## Which ending to use

| Action | Stops listening | Sends the prompt |
|---|---|---|
| Click the microphone again | Yes | No |
| Press Enter | Yes | Yes |

Because the transcription shows up as you speak, you can read it along the way. If the text says what you meant, Enter is the shorter route. If you want to look over the prompt before Claude receives it, click the microphone to stop and the text stays in the composer.